The Claude Cookbooks `model-check` command (`.claude/commands/model-check.md` in anthropics/claude-cookbooks) puts a lookup ahead of its checks. Its first instruction is for Claude to fetch the current list of allowed models from https://platform.claude.com/docs/en/about-claude/models/overview.md. Only after that does Claude go through the pull request's changed files and check the Claude model references they contain.